**Q: There's a negative USD 89.00 line in my PayPal settlement report with no deposit against it in QuickBooks. I think it's a customer refund and belongs with a credit memo. Is that right?**

If it is a refund, yes. According to the gotchas reference of the month-end-prep skill in Anthropic's small-business plugin, a PayPal refund appears as a negative transaction in the settlement report and should match a QuickBooks credit memo, not a deposit. Treating it as an unmatched outflow wrongly flags a legitimate refund as a problem. The reference's Bad example shows this mistake: a PayPal outflow of –USD 89.00 on March 18 is reported as a "Possible missing transaction" when it is really a refund to a customer.